A bakery owner spends her evenings on back-office work and wants Claude to take some of it on. She doesn't know the first step, and she suspects she would need a pricier subscription.

Anthropic's answer is Claude for Small Business, a Claude Cowork plugin built alongside QuickBooks, PayPal, HubSpot, Canva, DocuSign and other small business tools. It connects Claude to the tools an owner already uses. Anthropic said in September 2026 that it is available on any plan. To get started, Anthropic recommends two steps: install Claude for Small Business, and then ask Claude to "help me get onboarded onto the small business plug-in." Lina Ochman, Anthropic's Head of U.S. SMB, made this recommendation after finding that getting started with Claude Cowork was the hardest part for many workshop attendees.